An owner who blocks mobile access to Claude for the entire organization is blocked too, since the organization-wide choice exempts nobody. The way back is to change it from a computer. Changes can need up to 15 minutes, and things already open may run longer than that. New or tighter restrictions have to be confirmed. On Team and Enterprise plans, the control is found at Organization settings > Capabilities > Claude mobile apps, under the name Mobile app restriction.